**Q: Am I right that the Pi Security plugin for Claude has separate gatekeeper tools for issues and for pull requests, apart from its findings tools?**

Yes. The plugin has four gatekeeper tools, split evenly between issues and pull requests (abbreviated `pr` in the names), and two findings tools that stand apart from them:

```
pi_finding_get
pi_findings_list
pi_gatekeeper_issue_get
pi_gatekeeper_issues_list
pi_gatekeeper_pr_get
pi_gatekeeper_prs_list
```

All three pairs follow one naming pattern: a singular noun with `_get` and a plural noun with `_list`. That gives `finding` and `findings`, `issue` and `issues`, `pr` and `prs`. None of these six names ends in `_create`.